**Why the issuer alone cannot identify an Okta workload**

In Workload Identity Federation for the Claude API, two Anthropic resources govern trust. The federation issuer records which identity provider signs tokens. The federation rule states, in its `match` block, which of those tokens may be exchanged for an Anthropic access token.

With Okta, the issuer corresponds to an authorization server and not to an application. All service apps under one authorization server present the same issuer. A rule with no `subject_prefix` therefore matches every service app on that server, and any team able to register one could obtain a federated Anthropic token.

The distinguishing value is the `sub` claim. When a service app uses the `client_credentials` grant, Okta sets `sub` to the app's Client ID. Placing the full Client ID in `subject_prefix`, without a trailing `*`, restricts the rule to that app:

```json
"match": {
  "subject_prefix": "0oa1b2c3d4e5f6g7h8i9",
  "audience": "https://api.anthropic.com"
}
```

Finer-grained scoping comes from custom claims. An Okta administrator defines them in the authorization server's **Claims** tab, which adds them to the access token. On the Anthropic side, the rule tests them through the `claims` map or through a Common Expression Language (CEL) `condition`.

As an organization adds service apps, the number of rules should grow with them. Each app receives a separate federation rule, no rule is shared among apps, and every `match` block is held to the tightest scope that still serves its workload.